A product manager trying her hand at a Claude Code plugin is afraid that an automated process will race ahead and build the wrong thing. The `/plugin-dev:create-plugin` workflow in Anthropic's plugin-dev plugin tells Claude to wait for the user at five key decision points.

The first comes after Phase 1 (Discovery), to confirm the plugin's purpose. The second follows Phase 2 (Component Planning), where she approves the component plan. The third is after Phase 3, when she decides to proceed to implementation. The fourth follows Phase 6 (Validation & Quality Check), where she chooses whether to fix issues or proceed. The fifth comes after Phase 7 (Testing & Verification), to continue to documentation.

Three of the five pauses fall before implementation, so she can correct the purpose or the plan before any components are written.